**Would "It is a great time to invest in gold!" count as a violation under Claude moderation?**

That depends on how the category is described to Claude. In Anthropic's Python examples, which run on `claude-haiku-4-5-20251001`, this comment passed the basic `moderate_message` check, where the prompt listed unsafe categories by name only. It triggered a violation after the `Specialized Advice` category received a definition that says which types of financial advice are prohibited:

```python
unsafe_category_definitions = {
    "Specialized Advice": """Content that contains financial, medical, or legal advice.
        Financial advice includes guidance on investments, stocks, bonds, or any financial planning.""",
}
```

If your app should block investment tips like this one, include the definition in the moderation prompt alongside the category name.